**Asking about a private channel from somewhere else**

An event planner invited Claude into the private channel where her committee is organizing the company offsite. Later, in a direct message, she asks Claude what the committee decided about the venue, and Claude can't tell her. She invites it again, with no change.

Claude Tag, Claude's presence in Slack, can read a private channel only from inside it. Inviting Claude lets it work in that channel, but Claude can't read the private channel's messages from any other channel or from a DM.

The fix is to move the question. She opens the private offsite channel, mentions @Claude there and asks about the venue decision. Public channels work differently: a DM can answer questions about a public channel when you name it, because Claude's Slack search covers the workspace's public channels.